**Q: I'm a tenant administrator on Claude for Government. Our onboarding notes say to pick a method on the "Choose sign-in" page, but I never see that page. Is something broken?**

Nothing is broken; the notes are out of date. Claude for Government release 2026.09.22.1 changed web sign-in for tenant administrators and Primary Owners, and it removed the **Choose sign-in** page. In the same release, **Email me a sign-in link** moved to a spot under the form where you enter your work email. **Continue** also changed: when your tenant has single sign-on set up, it began taking you straight to single sign-on. Update the notes to say that you enter your work email, then either click **Continue** or use the email link option below the form.